**Which settings apply when a personal Claude account moves into Enterprise**

The organization's settings take precedence whenever they conflict with a user's personal Claude settings during a move into a Claude Enterprise workspace. This rule covers a person who holds both a personal account on the company's claimed email domain and an existing Enterprise account, and who decides to carry personal data over. That decision is made by selecting "Bring what you can," a permanent move available unless the organization has HIPAA readiness or customer-managed encryption keys (CMEK) turned on.